**`system_blocks_stripped` and `system_block_rerendered` in practice**

`system_blocks_stripped` and `system_block_rerendered` are patterns of the Claude API's preserved thinking diagnosis for mid-conversation `role: "system"` messages that were dropped, several at a time, or re-rendered in place. A sub-agent transcript replayed without its system messages is an example of dropping. The `prefix_diff.py` comparison script prints `messages[i] (system) changed` or `removed`. To fix either one, persist these messages together with the transcript and replay them verbatim.